Two people at an online bookshop want the same answer about weekly signups. Dev is an analyst who prefers to write his own queries. Ilse handles marketing, writes no query code at all, and understands a trend best when she sees it drawn.

According to its Claude marketplace listing, the PostHog connector serves both of them, because it lets users query analytics in either of two ways. Dev can use HogQL, the query option that the listing names alongside natural language. Ilse can use natural language and ask something like "How have signups changed week by week?"

The listing also says that results include inline charts, so users can visualize trends without leaving the conversation. Ilse therefore sees the shape of the signup trend in the same place where she asked her question, and Dev gets charts with his results as well.